**Lessons that resume after a break**

A language tutoring app runs conversations with Claude in which students reply after a minute or after a month. The developer is looking for a platform feature for these ongoing exchanges and wants to know what could catch her out.

Message threads on the Claude API are worth examining. They use a `thread` field, which has its own rules, and the SDKs offer helpers, so she should look for the one in her language. Two limits matter for her design. A thread lasts for a limited time, so the app needs a plan for a student who returns after it has ended. Some features are unsupported with threads, so she should compare that list with what the tutor relies on.

Thread lifetime, replay, availability and the unsupported features are described at `https://platform.claude.com/docs/en/build-with-claude/message-threads.md`.